**The five SCM connector flags of the Claude Code self-hosted orchestrator**

Leave these orchestrator flags unset, since the SCM connector isn't available in self-hosted environments (public beta, Team and Enterprise plans):

- `--scm-connector-host <host[:port]>`: GitHub Enterprise Server hostname to forward requests to; the port defaults to `443`.
- `--scm-connector-id <n>`: numeric ID of your organization's GitHub Enterprise Server connection, required with the host flag.
- `--scm-connector-provider <slug>`: provider path segment, default `ghe`, matching `^[a-z0-9-]{1,32}$`.
- `--scm-connector-ca-file <path>`: extra CA bundle in PEM format.
- `--scm-connector-host-rewrite <from>=<to_host:to_port>`: end-to-end testing only; redirects the TCP connection while keeping the Host header and TLS SNI.